**Preserved-thinking check: model and platform both matter**

The preserved-thinking check, which matches a replayed `thinking` block against the conversation that produced it, applies only to models with preserved thinking, such as Claude Fable 5.2 and Claude Haiku 5.5. A migration also identifies the platform: Claude API, Claude Platform on AWS, Amazon Bedrock, Google Cloud Vertex AI or Microsoft Foundry. Platforms that offer the related betas share the beta names but accept them differently, so availability and usage should be confirmed in the platform's own documentation.